Work on toxins, on pathogen proteins, or on any material an institution keeps under enhanced containment falls outside an ordinary binder campaign against a human therapeutic target. The Binder Gauntlet guide (anthropics/life-sciences) calls such work "a different project". Before declaring it, a user should consult their program contact, and it must not be run under the statement that covers the guide. The workflow the guide itself describes, de novo design of miniprotein binders with open-source tools, requires no High-risk Use add-on from the program.